**Questions and Answers: Studying Competitors with the Patsnap IP Plugin**

*What is the plugin, and who makes it?*
Patsnap makes the Patsnap IP Plugin and lists it in the Claude plugin marketplace. It offers patent search, analytics and intellectual property (IP) intelligence within an AI assistant, for work that includes prior art, freedom to operate and landscapes. According to the listing, each finding is traceable to its source.

*What does its Verified tier mean?*
A plugin at the Verified developer tier comes from a developer whose identity has been verified by Anthropic. The Patsnap IP Plugin holds that tier, and its marketplace categories are Legal, Law and Reference docs.

*Which skill profiles a single company?*
That is competitive-patent-analysis, used to analyze one company's representative patents and the technology directions in which it is strongest. The skill calls for confirming the company along with its subsidiaries. It also calls for verifying patent families, on the condition that the data permits it.

*Can the plugin look at competitors' products as well as their patents?*
Yes, through ip-eou-investigation, which is for users seeking third-party products that may use their own patents. It locates the relevant patents, explains the key features of their claims, researches competing products and organizes the evidence as a comparison.

*How does competitor activity feed into one's own patent planning?*
The ip-portfolio-analysis skill is built for planning patent protection for a project or a company. Over set dates and countries, it combines what competitors are doing with the coverage that the user already has. Its recommendations include technical directions and patent groups.